**Q: I don't want my key pasted into a Swift file while experimenting. How do people usually feed it to Claude for Foundation Models?**

The quick-start pattern reads it from the `ANTHROPIC_API_KEY` environment variable:

```swift
import FoundationModels
import ClaudeForFoundationModels

let model = ClaudeLanguageModel(
  name: .sonnet5,
  auth: .apiKey(ProcessInfo.processInfo.environment["ANTHROPIC_API_KEY"] ?? "")
)

let session = LanguageModelSession(model: model)
let response = try await session.respond(to: "Plan a 4-day trip to Buenos Aires.")
print(response.content)
```

The first statement builds the Claude model with the `.sonnet5` constant and the key. A `LanguageModelSession` from Apple's Foundation Models framework then wraps that model, `respond(to:)` sends the prompt, and `response.content` holds the answer. This beta package expects a Developer API key scoped to one workspace for development. Shipping calls for App Attest or a proxy on your own back end.